**In the Python SDK for Claude Managed Agents I see an importable `EnvironmentWorker` and also `client.beta.environments.work.worker(...)`. Are those two different worker implementations?**

They lead to the same class. `EnvironmentWorker` is the worker for self-hosted environments in Managed Agents (beta), and `client.beta.environments.work.worker(...)` is a factory that returns that class. You can import it from `anthropic.lib.environments` in Python or get it through the client's factory method, and either way you are working with `EnvironmentWorker`.

The factory sits in the `environments.work` namespace with three other client methods for self-hosted environment work: `client.beta.environments.work.poller`, `client.beta.environments.work.stats` and `client.beta.environments.work.stop`.